An engineer maintains a code-review bot that calls `claude-opus-5-5` through the Claude API. When a pull request about memory-safety bugs is declined, he wants a different model to answer. His plan is to pick any model name and resend the same payload.

Claude Platform documents this choice. A declined request is a refusal, and a model that takes it over is a fallback model. The "Fallback models" page of the refusals-and-fallback reference says which models can take over a refused request and what to change in the request when they do: https://platform.claude.com/docs/en/build-with-claude/refusals-and-fallback/reference/fallback-models.

He should choose the second model from that page and apply the changes it describes. Speed is one setting that needs care. If his own retry code resends a request containing `speed: "fast"`, he deletes `speed` to run at standard speed, keeping it only where he has fast mode on the fallback model, with any beta that it needs.